**Q: How do I bump effort mid-chat on Claude Fable 5.2 without losing my prompt cache? And do I have to repeat the change every turn?**

Use per-message effort. It's a beta feature, enabled with the `mid-conversation-output-config-2026-07-01` header, that changes the effort level within a conversation while keeping the prompt cache. There's no need to repeat it: once you make a change, it holds until another change replaces it.

Availability varies by platform, so check that yours supports it. If it doesn't, you can still change levels by setting a new top-level `effort` value on the next request. The drawback of that fallback is that it can invalidate the cached messages.